`claude --teleport` is a Claude Code CLI command that pulls a task started elsewhere into your terminal. It applies to long-running tasks that you began in Claude Code on the web or in the Claude mobile app. Teleport has one stated requirement: you need a claude.ai subscription to use it.

```bash
claude --teleport
```